**Q: We only use Cloudflare for R2 and D1, with no Workers at all. I believe Cloudflare MCP still applies to us. Does it?**

It does. The claude-automation-recommender skill in the Claude Code Setup plugin lists Cloudflare MCP as best for Cloudflare Workers, Pages, R2 and D1, and gives each of the four its own entry as a reason to recommend it. MCP stands for Model Context Protocol, and such servers connect Claude to external tools and services.

The skill pairs each product with what it provides: Workers with edge functions, Pages deployment with static site hosting, R2 with object storage, and D1 with an edge SQL database. Your R2 storage and D1 database match two of those entries.